When Claude cannot follow the code path all the way from an entry point to a suspected piece of default-reachable code, that candidate contributes nothing to the claims or the numbers. The report states what stood in the way of finishing the trace, and the candidate is marked unproven. The rule is part of Default Attack Surface Reduction, the first stage of the attack-surface-analysis skill in the Claude Security plugin.